**Where the orchestrator pattern applies**

The orchestrator pattern, with a big model planning and small models executing, is not limited to web research. The Claude Cookbook demonstrates it on Claude Managed Agents (beta) with search workers, but the same economics hold for any workload in which a cheap model can do the token-heavy leg. Document review, log analysis and codebase sweeps are further examples. The condition to check is whether the high-volume part of the job is something the cheaper model is able to perform.